`shared/cost-optimization.md` is the guide behind `cost-optimize`, the claude-api skill's workflow for bringing down what a Claude application spends. Its sibling, `latency-optimize`, works on a different quantity: the time per completed task, meaning the wait that the application's users feel. If an agent in the latency workflow offers `cost-optimize` and the user agrees, that yes only starts the cost workflow. Its sign-offs and billed runs still need approval of their own.